# A mentoring conversation about running commands in Claude Code

A new engineer asked a senior colleague why commands behaved differently after the team updated Claude Code past its early April 2026 releases.

"Claude ran a command with no path in front of it, and I never installed it," she said. He explained that version 2.1.91 (April 2, 2026) had let plugins ship executables in a `bin/` directory, and that the Bash tool could call those as bare commands. The program had come with a plugin.

She next described pasting `!ls` and landing in bash mode. That matched 2.1.89 (April 1, 2026), he said, which made pasting `!command` into an empty prompt behave like typing `!`. He added that the same version had put named subagents into the `@` mention typeahead.

On her Windows machine, a PowerShell tool command had asked for approval. He asked whether an argument to the external command held both a double-quote and whitespace. It did, and 2.1.89 had made the PowerShell tool on Windows prompt in that case instead of auto-allowing. The release had also extended `/env` to PowerShell tool commands, where previously it affected Bash alone.

Her last question concerned a command that auto mode had denied. He told her to open `/permissions`, go to the Recent tab and press `r` to retry, since 2.1.89 had started listing denied commands there and showing a notification. For automation, the version had added a `PermissionDenied` hook that fired after auto mode classifier denials and could return `{retry: true}` to tell the model that a retry was allowed.